**Briefing: Anthropic's "How to evaluate new models: four best practices from six teams"**

*Subject.* Anthropic's article on claude.com looks at how six organizations test new AI models against the work they actually do. The organizations are Optiver, Rogo, Deloitte, Walleye Capital, Factory, and Box, a group made up of a trading firm, a hedge fund, a consultancy, and three software companies.

*Why the question arises.* Anthropic's position is that public benchmarks are a useful place to start when trying to understand what a model can do. At today's capability levels, however, the margin between models on a benchmark cannot tell the whole story. Anthropic gives two reasons. Advanced models are starting to saturate many benchmarks, and the small gaps between scores are sometimes caused by infrastructure noise, not by performance.

*Illustration.* On a subset of SWE-bench Pro, Anthropic reports, Claude Opus 5.5 solved 89.9% of tasks and Claude Fable 5.2 solved 93%.

*What the teams have in common.* An eval is a test used to measure a model's performance on a set of tasks. Anthropic describes four practices across the six teams:

1. They build evals from real work.
2. They run every effort setting, the control over how much a model reasons before answering.
3. They score speed, cost, and consistency next to accuracy.
4. They keep checking the eval itself.

The article presents these as practices that other teams can borrow. For the mechanics of graders, trials, and pass rates, it points to Anthropic's separate guide to evals for AI agents.